**Q: From experience with Enterprise Admin API keys, write scopes don't include reads. So I need both scopes to fetch and then update our IP allowlist, right?**

The IP allowlist is the exception to that rule. On an Enterprise Admin API key, `write:ip_allowlist` allows reading your organization's IP allowlist as well as replacing it, so a fetch-then-update script can run with that scope alone.

Choose `read:ip_allowlist` when the key should only view the allowlist, such as for a job that reports its contents without changing them. Your general rule does hold for the other write and delete scopes, where you add the matching read scope. Note that the Admin API IP allowlist endpoints are in beta.